**Q: What keeps a Claude Code session from searching the web or delegating to subagents in an endless loop?**

Claude Code 2.1.212 added two limits, each with a default of 200. The first is a session-wide limit on WebSearch tool calls, meant to stop runaway search loops. It is tunable through the environment variable `CLAUDE_CODE_MAX_WEB_SEARCHES_PER_SESSION`. The second is a per-session cap on subagent spawns, meant to stop runaway delegation loops, and `CLAUDE_CODE_MAX_SUBAGENTS_PER_SESSION` overrides it. Running `/clear` resets the subagent budget. The two limits have separate variables, so you can change the search limit and the subagent cap independently.